`session.send` is the Claude Code mod event that fires when a message is about to leave the session, whether it comes from the SendMessage tool or from a mod. Its useful fields are `e.to`, `e.text`, and `e.origin.kind`, which is either `model` or `plugin`. A hook that only observes returns `next(e)` so the message passes through unchanged:

```javascript
on('session.send', async ($, e, next) => {
  return next(e)
})
```